**Briefing: how the chief of staff agent's sample report treats risk and alternatives**

Among the Claude Agent SDK recipes in the anthropics/claude-cookbooks repository is a chief of staff agent, and `claude_agent_sdk/chief_of_staff_agent/output_reports/hiring_decision.md` shows the kind of report it outputs. The company, TechStart Inc, is invented and the figures are illustrative. The document covers the budget impact of hiring 3 senior engineers, alternative options, risks and a final recommendation.

**Risks.** Eight risks fall into three categories, and every entry states an impact level, a probability and a mitigation.

- Financial: fundraising pressure (HIGH, 40%), stalled revenue growth (HIGH, 35%) and an economic downturn (CRITICAL, 30%).
- Operational: management bandwidth (MEDIUM, 60%), integration issues (MEDIUM, 30%) and hiring timeline slips (LOW, 65%).
- Market: competitor acceleration (MEDIUM, 40%) and key engineer attrition (HIGH, 20%).

A risk mitigation dashboard closes the analysis. Financial risk is rated MEDIUM-HIGH and owned by the CFO, with revenue tracking and Series B prep as priority actions. Operational risk is MEDIUM and belongs to the VPE, covering management hiring and onboarding. Market risk, also MEDIUM, goes to the CEO/VPE for competitive analysis and retention.

**Alternatives.** Risk also appears as a column when the report compares other routes to hiring three US seniors simultaneously. Staggered hiring scores 9/10 and is rated low risk. Contractors score 6/10, "Good for short-term only", at medium risk. A mix of 2 senior and 2 junior engineers scores 7/10 at low risk, and an offshore/nearshore team scores 7/10 at high risk. The summary table lists monthly cost, 12-month total, runway impact (the change in months of remaining cash) and velocity alongside that risk rating.